Ingrid, a UX researcher, wants to check tooltips that appear only when the pointer rests over a chart's data points. Pressing a button there would open a different view, so the pointer has to arrive and stay without clicking.

That case belongs to `mouse_move` in the computer toolset of the Claude beta Messages API. Its input, `BetaComputerMouseMoveInput`, moves the cursor to a `coordinate`, an array of exactly two numbers: x pixels from the left edge and y pixels from the top edge.

```json
{"coordinate": [512, 280]}
```

The action's description limits its use: "Use this ONLY to hover without clicking; otherwise use a click action directly." When Ingrid's flow later needs to press a button, a click action such as `left_click` takes its own coordinate, so no move is needed beforehand.